Set Workspace Rate Limits, a beta organization endpoint of the Claude API, can be called with curl against `api.anthropic.com`. The example below authenticates with an API key as a Bearer token and sets the `fast_itpmca` limiter type to 0 for one rate-limit group in a workspace. The `anthropic-version` header is optional.

```bash
curl https://api.anthropic.com/v1/organizations/workspaces/$WORKSPACE_ID/rate_limits/$RATE_LIMIT_ID \
    -H 'Content-Type: application/json' \
    -H 'anthropic-version: 2026-10-21' \
    -H "Authorization: Bearer $ANTHROPIC_API_KEY" \
    -d '{
          "limits": [
            {
              "type": "fast_itpmca",
              "value": 0
            }
          ]
        }'
```